**Q: Where does bar-prep-questions get my jurisdiction and weak subjects from?**

It reads them from your practice profile. The bar-prep-questions skill in the law-student plugin of Anthropic's claude-for-legal repository loads this file:

```
~/.claude/plugins/config/claude-for-legal/law-student/CLAUDE.md
```

From it the skill takes your bar jurisdiction, exam format (NextGen, traditional UBE or state-specific), weak subjects and prep course. If the exam format isn't specified, the skill runs its exam-type gate before continuing, which means Claude asks you about the format before generating anything. If a jurisdiction is specified, the skill applies its jurisdiction handling rules: questions are labeled by which body of rules governs them, and divergences between the majority rule and your jurisdiction's rule are flagged explicitly.